A developer tallying tool calls by hand may reach a higher number than the Claude API does when it evaluates tool result clearing. The gap can come from async tools. If four of ten calls were answered with `status: "running"`, those four are not counted for a `trigger` in `tool_uses`, and they are not counted for `keep` either. This counting rule is part of `clear_tool_uses_20250919`, a strategy of the beta context editing feature.